**The `memory_id` filter on version listings**

`memory_id` is the argument that narrows a version listing in a Claude Managed Agents memory store (beta) to the history of a single memory. Versions are immutable records written on every mutation, and they belong to the store, so the Python SDK call takes the store ID first. Results arrive newest first, and every entry carries an `id` and an `operation`.

```python
versions = client.beta.memory_stores.memory_versions.list(
    store.id,
    memory_id=mem.id,
)
for version in versions:
    print(f"{version.id}: {version.operation}")
```

Here `client` is the SDK client, `store` is the memory store and `mem` is one memory in it.